To spare users the pause that summarizing causes in a long Claude API session, have the summary written before it becomes urgent. Left to a token threshold, summarization lands on whichever request crosses that threshold, and that request produces the summary before anything else. The alternative is a separate background request, sent while room remains, which returns the summary without holding up any turn. That alternative is the on-demand form of compaction, and it can be used only where it is offered.